On Monday mornings the operations lead at a subscription software business opens a banking site, a ledger, a billing dashboard and a metrics spreadsheet, then copies numbers between them to work out how the month is going. He would like to ask his questions in one place.

The QuickStart plugin in the Claude marketplace is aimed at this problem. According to its listing, QuickStart brings a company's accounting, banking, subscriptions, SaaS (software as a service) metrics and reporting into Claude. The listing gives three purposes: understanding what is happening in the business, getting answers from the financial data, and taking action "without jumping between tools".

Those five areas match the tabs he keeps open. He starts with the "Add to Claude" button at claude.com/marketplace/plugins/quickstart.